The Abacum plugin for Claude lists 24 tools on its Claude marketplace page, and every tool name begins with the prefix `abacum_`. Seven of them are data and query tools:

- `abacum_describe_data`
- `abacum_execute_sql`
- `abacum_search`
- `abacum_list_tables`
- `abacum_unload_tables`
- `abacum_get_datasets`
- `abacum_describe_dataset`

The plugin lets users ask Claude about their business and get answers from their data in Abacum, a business planning platform.